Switching to another `ant` profile or org after a lockfile has been written leaves `claude-lock.json` tied to the earlier credentials. For the self-hosted sandbox demos in anthropics/claude-quickstarts, the runbook says that deleting the lockfile lets `ant apply` create new resources in the workspace now in use, while passing `--profile` with the profile that wrote it re-runs against the workspace it tracks. The mismatch is announced as `tracks resources on workspace X, but the credentials in use target Y`.